`slab/`, `media/` and `slab-manifest/` are top-level folders that hold retained data in a customer-held Amazon S3 bucket for Enterprise Frontier Safeguards (EFS) on Claude Platform. Each grant and rule written for retained data holds under `safeguards-data/` too. The same bucket stores two other kinds of content. Transcripts live under `transcripts/`, while review files are spread over four folders: `review-cases/`, `review-responses/`, `review-summaries/` and `review-notices/`. The Terraform setup creates this single bucket for all three kinds of content.